Client code that catches a refusal from Claude Fable 5.2 and resends the prompt to another model duplicates work the Claude API can do on the server. In a single call, the API can take the declined request and run it again, unchanged, on a fallback model. The beta request parameter that enables this is `fallbacks`. It does not work through the Batches API or on Vertex AI, Amazon Bedrock or Microsoft Foundry, and Claude Platform on AWS is not listed as supporting it; on those cloud platforms, register `BetaRefusalFallbackMiddleware` on the client.